Fyxer, a plugin for Claude, drafts email replies from a description. The user says what they want the message to convey, and the plugin returns a reply written in that user's voice. Its Claude marketplace listing describes the resulting draft as "ready to send". The plugin's tool list includes one named `draft_email`.